Input that an agent should work on, a CSV export for instance, can be given to a Claude Managed Agents session as a file resource. Such a file goes through the Files API, which uploads and manages files for that purpose. An application that speaks HTTP directly sends `POST /v1/files`. One built on the TypeScript SDK passes the file to the upload method, written as `client.beta.files.upload({ file })`.